# How to run an accessibility audit with the Design plugin

The accessibility-review skill audits a design or page for compliance with the WCAG 2.1 AA accessibility standard. It belongs to the Design plugin in Anthropic's knowledge-work-plugins GitHub repository, at `design/skills/accessibility-review/SKILL.md`. The plugin is designed primarily for Cowork, Anthropic's agentic desktop application, and also works in Claude Code.

**Install the plugin.**

```bash
claude plugin marketplace add anthropics/knowledge-work-plugins
claude plugin install design@knowledge-work-plugins
```

**Start the audit.** The explicit form is a slash command whose argument is a Figma URL, a URL or a description of the design:

```
/accessibility-review $ARGUMENTS
```

Plain language works as a trigger too. The skill's description names the phrases "audit accessibility", "check a11y" and "is this accessible?" It also applies when a design is being reviewed before handoff for color contrast, keyboard navigation, touch target size or screen reader behavior.

**Work through the testing approach.** The skill sets out five steps in this order:

1. Run an automated scan. By the skill's own estimate, this catches about 30% of issues.
2. Navigate using only the keyboard.
3. Test with a screen reader. The skill names VoiceOver and NVDA.
4. Verify color contrast.
5. Zoom to 200% and see whether the layout breaks.

Since the skill credits the scan with roughly 30% of issues, stopping after the first step leaves most problems unfound by that estimate.